**Reading an `io.github` server name**

A name such as `io.github.my-username/weather` ties a Model Context Protocol (MCP) listing to the account `my-username` on GitHub, and the domain hosting the remote endpoint is left unverified. Users should not read the name as proof about that domain. The account-level proof is the result of publishing with GitHub authentication in the MCP Registry, which is currently in preview.